An added host on a Claude Enterprise MCP tunnel uses the certificate authority (CA) of its first host. This matters during the CA check that an organization runs after setup and on a schedule. In that check, the CA fingerprints printed from the tunnel's installs are compared with **Certificates** on the tunnel's page, found in **Organization settings > Tunnels**.